**How do I get both things: a tool that reliably gets called, and some reasoning from Claude beforehand?**

Forcing the call won't give you both. With adaptive thinking on the Claude API, a `tool_choice` of `any` or `tool` produces a response that begins with the call itself and contains no thinking block. Some models don't support forced tool use at all, and they reject those values on every request. To leave room for reasoning, set `tool_choice` to `auto` and state in the prompt when the tool should be called, for example, "Call `get_weather` whenever the user asks about conditions in a city." Claude can then think ahead of the call when the request calls for it. If the input's shape must be guaranteed, add strict tool use.